Priya built a scheduling tool for tutors that connects to their Zoom accounts. The first renewal of a tutor's access succeeds, but the second one fails, and the tutor has to sign in again.

Her code is probably reusing an old refresh token, the credential an app exchanges for fresh access. According to the zoom-oauth skill in the partner-built Zoom plugin (anthropics/knowledge-work-plugins), Zoom rotates refresh tokens: each refresh returns a new refresh token, and the old one becomes invalid. An app that fails to save the new token presents a dead one next time and gets error 4735, refresh token invalid.

The fix is to overwrite the stored refresh token with the new one after every refresh, rather than keeping the one from the original sign-in. The skill points to `examples/token-refresh.md`, which describes an auto-refresh middleware pattern.